The public API of the `anthropic` Rust crate, Anthropic's client library for the Claude API, has types from six other crates: `http`, `http-body`, `bytes`, `serde`, `serde_json` and `futures-core`. A type from any crate outside that list appears only behind a Cargo feature. The CLAUDE.md of anthropics/anthropic-sdk-rust gives this rule among those on what a release may change.